**The `cost_report` endpoint**

`cost_report` is the Cost API endpoint of Anthropic's Usage & Cost Admin API, and it returns an organization's financial data for Claude API use. Call it with a GET request to `https://api.anthropic.com/v1/organizations/cost_report`. Authentication takes an Admin API key, which has the format `sk-ant-admin...`. The `starting_at` and `ending_at` parameters bound the period and are timestamps formatted as `%Y-%m-%dT%H:%M:%SZ`. A Python request for the previous UTC day looks like this:

```python
import os
from datetime import datetime, time, timedelta
import requests

end_time = datetime.combine(datetime.utcnow(), time.min)
start_time = end_time - timedelta(days=1)

response = requests.get(
    "https://api.anthropic.com/v1/organizations/cost_report",
    headers={
        "anthropic-version": "2023-06-01",
        "x-api-key": os.getenv("ANTHROPIC_ADMIN_API_KEY"),
        "Content-Type": "application/json",
    },
    params={
        "starting_at": start_time.strftime("%Y-%m-%dT%H:%M:%SZ"),
        "ending_at": end_time.strftime("%Y-%m-%dT%H:%M:%SZ"),
    },
    timeout=30,
)
```